**One profile, whole app: safe to create it?**

*Claude Platform on AWS, EFS. Want a single user profile covering our entire product. It's only one API call, so can I make it now?*

Hold that call. If your design puts the whole application under one user profile for Enterprise Frontier Safeguards (EFS), ask your Anthropic account team first, and create no user profiles until you have done so. The rule says *any* user profiles, so the single profile you have in mind is included. It applies on Claude Platform on AWS and equally on Claude Models on Google Cloud (Anthropic managed). The order is to raise the one-profile plan with the account team and only afterward begin creating profiles.